**Worked Example: Surveying a Drug Class with the Maven Bio Connector**

This walkthrough follows an analyst who uses Maven Bio, a plugin from the Claude marketplace, to study a competitive field. Each step draws on a capability named in the plugin's listing.

**Step 1: Find candidates by criteria.** The analyst types "Phase 3 KRAS G12C inhibitors," one of the listing's own sample queries for discovery by criteria. No special syntax is needed, since the listing says users ask in plain language. Its other sample, "public oncology companies with late-stage pipelines," applies the same kind of search to companies.

**Step 2: Build the landscape.** The analyst picks an indication, the condition a drug is meant to treat, and asks for the competitive picture. According to the listing, a landscape query returns the programs in that indication, and the connector can group them by phase, company or mechanism.

**Step 3: Count.** To put numbers on the picture, the analyst uses the connector's counts and aggregations across the entity graph, the web of linked records that Maven Bio maintains.

**Step 4: Check the evidence.** The listing describes Claude resolving the entity, pulling canonical records and then reading the primary source. The searchable documents are FDA filings, SEC filings, clinical papers, press releases and conference abstracts, and each can be read as full text, structured sections or extracted citations. If the analyst questions a claim about an approval, the listing says the claim traces back to the FDA letter itself.